Insurance work, as Anthropic's guide "Claude for the financial industry" describes it, sits across a mix of structured data and unstructured documents, much of it in regulated filings. The guide says Claude can improve accuracy across the books, from filing accuracy to effective tax rates and recon (reconciliation) error rates. Its illustrative insurance use cases are actuarial workbook review, regulatory filing slides prep, and scenario and liability modeling.